Some staff at a consulting firm have switched on the option that puts Cowork's features inside claude.ai chat. The operations manager wants to know how often a proposal-drafting skill was used by those people, and whether in ordinary conversations or in Cowork sessions.

That option is Chat and Cowork unified, and Get Skill Usage (`/v1/organizations/analytics/skills`, Claude Enterprise, `read:analytics` scope) reports it in `chat_cowork_unified_metrics`. The field records skill use while members had the feature on, in two parts:

```json
"chat_cowork_unified_metrics": {
  "chat": { "distinct_conversation_skill_used_count": 0 },
  "sessions": { "distinct_session_skill_used_count": 0 }
}
```

`chat` covers chat conversations and `sessions` covers Cowork sessions. In date-range mode, a count is null where it cannot be computed. Where Chat and Cowork unified is not available, the field is omitted entirely, so parsing code should treat it as optional.